**Q: Who tidies up the final proof in math-olympiad, and at what point in the workflow?**

A separate presentation agent does it, after verification. The math-olympiad skill, from Anthropic's claude-plugins-official repository, treats correctness and elegance as separate steps. Correctness is established first. The presentation agent then receives the already verified proof and finds the cleanest way to state it. The skill's rationale is that a verified-correct proof is often not a beautiful one, and that the order of discovery is rarely the best order of presentation. The agent is launched fresh, uses the prompts in `references/presentation_prompts.md`, and outputs a LaTeX-formatted proof. If `pdflatex` is available, the proof is also compiled to PDF via `scripts/compile_pdf.sh`.